At 50%, 75%, 95%, and 100% of a budget, Claude Enterprise sends email alerts to admins who hold billing permissions. Choosing the size of that budget is also assisted, since the group's recent usage is the basis for an amount suggested during setup. Both behaviors are part of pooled group budgets, the shared monthly budgets for groups that Anthropic announced as generally available on October 28, 2026.